A revenue operations specialist is writing internal notes on a plugin her team added to Claude. One page of the notes must name the tools that fill in details about individuals or work out who a person is, so colleagues recognise them when they appear.

For the Crustdata plugin, the people enrichment and identification tools include these five:

```
crustdata_people_enrich_v2
crustdata_people_contact_enrich
crustdata_batch_person_contact_enrich
crustdata_person_identify
crustdata_github_enrich
```

Two of the names concern contact enrichment, `crustdata_people_contact_enrich` and `crustdata_batch_person_contact_enrich`. The general one is `crustdata_people_enrich_v2`, identification appears as `crustdata_person_identify`, and `crustdata_github_enrich` names GitHub. Crustdata's listing describes people enrichment as covering work emails, phone numbers, full work history and education.